The **Content capture** checkboxes (set once per organization) and the `otlpContentCapture` key (deployed to each device) are the two settings that choose content for Cowork's OpenTelemetry events, a Team and Enterprise monitoring feature. A Cowork session that runs on the user's computer follows both of them. A session on a third-party deployment is different: it follows only the key.